**Where does the token budget go with Claude's adaptive thinking?**

*I switched my Claude API request to adaptive thinking and left `budget_tokens` in place, since I figured that thinking always needs a budget. Now this comes back:*

```text
thinking.adaptive.budget_tokens: Extra inputs are not permitted
```

It doesn't go anywhere, because adaptive thinking has no token budget. In this mode Claude can skip reasoning on requests that it can answer directly, and the API treats `budget_tokens` as an extra input and returns a 400 `invalid_request_error`.

Delete `budget_tokens` from the `thinking` field and set effort in its place. Raise effort when requests need more reasoning, and lower it when they don't.